Someone who wants Vanguard's model portfolio data and content available inside Claude can find a connector for that purpose in the Claude marketplace. The connector, meaning a link between Claude and an outside data source, carries the name Vanguard Advisor Tools. According to its marketplace listing, the job it does is bringing Vanguard's model portfolio data into Claude.